**Q: What's the platform-wide rule for how much of Claude's earlier thinking survives into turn ten of a conversation? I want to write one number in our design doc.**

There is no single rule to write down. When a Claude API conversation contains thinking blocks (the blocks that hold Claude's reasoning) from earlier turns, the model handling the request decides which of them are kept. Retention therefore varies between Claude models, and your design doc should record it per model and revisit it when you change models.

That decision belongs to the model, so your code shouldn't imitate it by editing history. Send each assistant turn back exactly as it came. A thinking block that was edited, reordered, or dropped from a run of blocks produces a 400 `invalid_request_error`, whichever assistant turn it sits in.